While building a QA bot for a recipe site, a developer turns on console reading in the driver's settings and gets a configuration error. The driver class has no method for reading the console.

This is the expected behavior of the browser toolset in the Anthropic Python and TypeScript SDKs (beta). `configs` enables or disables members, the toolset's individual tools, and enabling one that your class doesn't implement is a configuration error. This Python line fails when the driver class `MyBrowser` lacks `read_console`:

```python
browser = MyBrowser(backend, configs={"read_console": {"enabled": True}})
```

The direct fix is to implement `read_console` in the class, or to drop the entry.

One exception exists. If the class overrides `execute`, there is no such error, because the SDK then counts every member as implemented. In that case the developer must use `configs` to turn off members that are offered but that the driver can't serve.